# Design note: a toolset for an MCP server with many tools

**Context.** Our application calls the Claude Messages API through the MCP connector (beta), which connects to remote Model Context Protocol (MCP) servers. The calendar server has a large tool set that can change over time. Its configuration lives in one `mcp_toolset` entry in the request's `tools` array.

**Deferring descriptions.** Each tool has two boolean settings. `enabled` is `true` unless changed, and `defer_loading` is `false` unless changed. We set `defer_loading` to `true` for the whole set, so tool descriptions are left out of what the model initially receives, and we pair this with the tool search tool, which searches across large tool sets.

**Overriding one tool.** We also disable `search_events`:

```json
{
  "type": "mcp_toolset",
  "mcp_server_name": "google-calendar-mcp",
  "default_config": {"defer_loading": true},
  "configs": {"search_events": {"enabled": false}}
}
```

Values merge per field. An entry in `configs` outranks `default_config`, and `default_config` outranks the system defaults. The override therefore needs only the field it changes: `search_events` is disabled and still has `defer_loading: true`, while the remaining tools are enabled and deferred.

**Pinning the tool list.** The toolset's own optional `tools` array, distinct from the request-level `tools` array, stores a pinned copy of the server's tool list. With it, a server-side change doesn't alter what Claude receives partway through a conversation. Pinning works under `mcp-client-2026-09-15` or `mcp-client-2026-11-21`, and not under `mcp-client-2025-11-20`. We will send one of the two supporting headers, chosen from those our platform accepts.

**Caching.** An optional `cache_control` object on the toolset configures a prompt caching breakpoint for it.